The browser of a contractor helping a landscaping-quote company is still signed in to her own consultancy's Anthropic organization. She is about to click the application link for the client, which wants to offer franchise groups customer-controlled storage for Claude traffic on Amazon Bedrock.

That link opens the Verification Portal, part of applying to become an Enterprise Frontier Safeguards (EFS) platform. The organization used there matters, because an applicant can't unlink an AWS account itself once it is linked to an Anthropic organization. The right one is the organization that will hold the user profiles, which identify each end customer to Anthropic. Here that is the client's organization.

The portal steps are:

1. Sign in to the organization that will hold the user profiles.
2. Link the AWS account and apply to be a platform.
3. Accept the EFS terms for customer use.